Nadia is writing a desktop chat client, and connected tools sometimes need to ask the user a question mid-task. Her first draft sends back a simple yes or no, so a server cannot tell a person who refused from a person who just closed the window.

The Model Context Protocol (MCP) solves this in elicitation, the feature that lets a server request information from a user through the client. In the 2026-07-28 specification, every elicitation response uses a three-action model. The `action` field is `"accept"` when the user approved and submitted, `"decline"` when the user explicitly refused, and `"cancel"` when the user dismissed the request without choosing.

Nadia needs only one mapping, because the same three actions apply in form mode, which collects structured data, and in URL mode, which sends the user to an external page.